IDs in the Claude Compliance API should be treated as opaque strings when downloading content or getting metadata for Claude Enterprise chats. Choose the endpoint by where the ID came from, not by how it starts. An entry in a message's `generated_files` array, for instance, can have either a `claude_gen_file_` ID or a `claude_file_` ID. The prefix matters only when deleting files that Claude gave a user.